**Q: I imported `ClaudeForFoundationModels` and went looking for a client object to send raw Messages API requests. Where is it hiding?**

The package isn't designed for that job. Claude for Foundation Models (beta, Swift, OS 27 betas) is not a general-purpose client for the Messages API. What it exposes publicly is the provider conformance that lets Apple's Foundation Models framework use Claude, together with types that configure the provider and report on it. Examples of those types are `ClaudeLanguageModel`, `ClaudeModel`, `AuthMode`, `ClaudeServerTool`, and `ClaudeServerToolActivity`. You talk to Claude by passing a `ClaudeLanguageModel` to a `LanguageModelSession`. For direct access to the Messages API in another language, use Anthropic's Client SDKs.